**Isn't `server/discover` basically the new `initialize`, so my client has to call it before anything else?**

It isn't. In Model Context Protocol (MCP) revision `2026-07-28`, the obligation falls on servers, which MUST implement `server/discover`. Clients are not required to call it. A client MAY send it ahead of all other requests to learn up front which protocol versions the server supports. It is equally free to skip that step, invoke any RPC directly, and handle an `UnsupportedProtocolVersionError` if the server rejects its preferred version. One situation does rely on the call: a client on the stdio transport that must also work with legacy, `initialize`-based servers uses `server/discover` as a probe to tell which kind of server it has reached.